**One file check settles the report script**

Before an eval hill-climbing report can be built, a single question has to be answered: is the full viewer on disk? The lookup starts from the base directory of the claude-api skill, which provides `/claude-api hillclimb`.

- Present: run `shared/evals/report/build-report.mjs`, the full viewer.
- Absent: run `shared/evals/report/build-report-lite.mjs`, the lite builder.

The rule applies each time a round's report is regenerated for the flow directory `.claude/hillclimb/<flow>/`.